Suppose a law firm's app uses Claude to answer questions about contracts and sends each contract by its file ID. To measure a request before sending it, the app has to supply the contract as base64 for the counting step, then may go back to the file ID for the actual request. The same holds for files sent by URL. The reason is a limit of token counting in the Claude API: `client.messages.count_tokens()` is unable to count files referenced by URL or file ID.